The Binder Gauntlet guide, in Anthropic's `anthropics/life-sciences` repository, says nothing is sensitive on the first run, because the sample target is public and the designs are new sequences that belong to the user. On a user's own targets, the target identity, the site and the designed sequences may all be confidential to their programme. The guide therefore advises keeping the work volume, the image registry and the outputs where such material is allowed, and notes that the transcript and job logs contain it too.